**The in-app configuration window**

The in-app configuration window of Claude Desktop on third-party (3P) opens from **Developer → Configure Third-Party Inference…**. For most settings it is the easier way to build a configuration. It validates the values entered, it shows the requirements of each provider, and it exports directly to a `.mobileconfig` or `.reg` file. Writing a mobile device management (MDM) profile, registry policy or bootstrap response by hand remains possible for administrators who choose to do so.